**"Can I just try CMEK on a workspace and see what breaks?"**

Don't treat it as a trial on a workspace you care about. On Claude Platform, attaching a customer-managed key (CMEK, a key you hold in your own key management service) is permanent, and the key turns off some features. For those reasons Anthropic recommends checking three things in the customer-managed encryption keys guide before you attach:

1. Which features a key turns off.
2. What your key encrypts.
3. What revoking or disabling your key does.

On the third item, note that deleting the key is irreversible. You can't undo it.